Deleting a session in Claude Managed Agents (beta) also deletes the files that the session produced, so download the ones you want to keep first. Three kinds of resources are not deleted with the session: files you uploaded, memory stores, and vaults. Each of those has to be deleted separately.